A deploy fails, someone runs it again with no other change, and it passes. That outcome usually points to a race or a brief dependency blip, which can be expected to recur. The working retry counts as evidence about the failure and does not close it, so the entry in `lessons.md` should stay marked unresolved and mention that a retry was used. This rule comes from the deploy-rollout triage reference in Anthropic's On-Call Kit, which cites three fictional cases: INC-135, INC-140 and INC-153.